`start_new_session=True`, passed to Python's `subprocess.Popen` when launching the shell for the Claude API bash tool, puts bash in its own process group. That grouping lets a timeout kill every child process. The flag only prepares for the timeout, which your application must still add: a complete implementation responds to a hung command by killing the shell along with all processes it started, and then restarting the session.

```python
start_new_session=True,  # own process group: a timeout can kill every child
```